Who vouches for the agent now? An engineer at a print-on-demand poster shop raises the question while planning a move to a self-hosted Claude Managed Agents server. The shop's order service accepts calls from the fulfillment agent when the agent presents a credential that Anthropic has signed.

On the hosted service, that credential is a workload authorization grant. Grants that Anthropic signs aren't available on a self-hosted server, because the server is its own token issuer. The replacement is to have the server sign a token for each agent, so the fulfillment agent carries a token that came from the shop's own server.

The plan should therefore cover the order service as well, since code there that expects Anthropic as the signer will be looking at a different issuer after the move.